**Q: We hooked up a new connector after setting up employment-legal. Is there a way to have the plugin notice it without sitting through all the questions again?**

Use the `--check-integrations` flag on the setup skill of the `employment-legal` plugin (anthropics/claude-for-legal):

```
/employment-legal:cold-start-interview --check-integrations
```

With that flag, `cold-start-interview` skips the interview. It re-runs only the `What's connected?` check from Part 0, the opening part that covers role and integrations. It then rewrites the `## Available integrations` table in the plugin's configuration file at `~/.claude/plugins/config/claude-for-legal/employment-legal/CLAUDE.md`. The questions about states, countries, review triggers and severance practice are not asked in this mode.